**Planning async tools in Go. Can I adapt the ordinary tool loop, or use the runner?**

*I figured one of the two standard approaches would cover it.*

Neither works as it stands. The Go SDK's beta tool runner (`BetaToolRunner`), normally the recommended way to handle Claude API tool use, doesn't support async tools, so they require a manual loop. The standard manual loop, which defines tools with `ToolParam`, checks `StopReason`, executes the tools and returns `tool_result` blocks, isn't the template to copy either. Async tools have a pattern of their own, and your loop should follow that async-tools pattern.